**Pull request review: configuration and cost note for a log-triage agent**

The change adds an agent to Claude Managed Agents with these settings and assumptions:

| Item | Proposed value |
| --- | --- |
| Model | Claude Opus 5.6 |
| `model.speed` | `"fast"` |
| `model.inference_geo` | `"us"` |
| Token estimate | Measured on Claude Opus 4.5 |
| Pricing assumption | Standard rates, minus the Batch API discount |

**Model: approved.** Claude Opus 5.6 is the recommended starting point for most agent workloads. Once triage quality is established, please try a lower effort level, then Claude Sonnet 5.6 or Claude Haiku 5.5. Rank the candidates by cost per completed task.

**`model.speed`: update the cost note.** A value of `"fast"` puts the agent's sessions on fast mode premium pricing. The note lists standard rates, so either the setting or the note has to change.

**`model.inference_geo`: update the cost note.** Pinning it to `"us"` bills the tokens of every session that runs this agent at 1.1x standard rates. The Messages API charges the same multiplier for US-only inference.

**Token estimate: redo.** Claude Opus 4.5 predates the newer tokenizer used by Claude 4.7 and later models and by Claude Mythos Preview (`claude-mythos-preview`). The same logs will produce approximately 30 percent more tokens on Claude Opus 5.6.

**Batch discount: blocking.** Managed Agents sessions are stateful and interactive, and they have no batch mode, so the Batch API discount never reaches them. If some of this work is not time-sensitive, such as weekly log summaries, that part could move out of the session and onto the Batch API to save money.